A surgeon leading a study of an implant finds that the general entry rules, such as age and lab values, say nothing about whether a patient suits the operation itself.

The clinical-trial-protocol skill from Anthropic's GitHub repository anthropics/healthcare reserves room for this. After the standard inclusion criteria in Section 5.1, Step 2 tells Claude to add 3-5 disease- or intervention-specific criteria, numbered 11-15 in its structure, tailored to the intervention and indication. Its examples are measurable disease per RECIST (criteria for assessing tumor response), a specific symptom severity, no active CNS (central nervous system) metastases, and being a candidate for a specific procedure. The last example fits the surgeon's case. The skill supports both medical devices and drugs, and its output is a preliminary protocol that does not substitute for professional review.